**Review comments on a team cheat sheet for Claude Code agent view**

A teammate drafted notes on agent view, the research-preview screen (`claude agents`) for Claude Code background sessions. Attaching opens a session's full conversation, and the peek panel (`Space` on a row) lets you reply without attaching.

```text
1. Attached sessions support every command.
2. Always attach to manage MCP servers.
3. Ctrl+C detaches.
4. Close the /btw overlay before leaving.
5. Backgrounding with ← can't be undone.
6. Press Ctrl+S on every launch for directory grouping.
```

**Line 1** needs its exceptions. A `/ship` or `/steward` watch doesn't start in a background session, and on Linux `/desktop` isn't available in one.

**Line 2** is too broad. From the peek panel you can send `/mcp reconnect <server>`, `/mcp enable <server>` or `/mcp disable <server>`. Attaching is the fix when `/mcp` or `/install-github-app` leaves text like `open this session to manage MCP servers` on the row: press `Enter`, then type the command again at the prompt.

**Line 3** is wrong for a single press, which cancels a running response or `!` shell command. Two presses on an empty prompt detach.

**Line 4** is unnecessary from Claude Code v2.1.257, where `←` detaches with the overlay open. An unfinished side question keeps running, and the overlay returns with it or its answer when you reattach.

**Line 5** is wrong. After `←` moves a session to the background, `Esc` takes you back to the conversation; if `Still starting` appears, try `Esc` again shortly. You can also press `Enter` on a row to open that session, or `Ctrl+C` twice to reach your shell.

**Line 6** should say "once". The directory grouping chosen with `Ctrl+S` persists across runs.